**Q: My team uses "TTFT" and "latency" interchangeably when we talk about Claude response speed. Aren't they the same number?**

They are related but not the same. TTFT stands for time to first token, and it measures one specific thing: the time it takes to generate the first token of a response. That makes TTFT a component of overall latency, so a TTFT figure should not be reported as the latency of the whole request. When your team compares measurements, label each one as either TTFT or overall latency. This distinction comes from the Claude documentation used in the Claude Cookbook guide "Retrieval augmented generation", published July 2, 2024.